**What is the minimum I need to put in `tools` to turn on the advisor?**

Three fields are required for the advisor tool in the Claude Messages API. Set `type` to exactly `"advisor_20260301"`, set `name` to exactly `"advisor"`, and set `model` to the ID of the advisor model. The advisor is the higher-intelligence model that your request's main model, called the executor, consults mid-generation. The tool is in beta, so send the `advisor-tool-2026-03-01` beta header. In Python:

```python
client = anthropic.Anthropic()

response = client.beta.messages.create(
    model="claude-sonnet-5",
    max_tokens=16000,
    betas=["advisor-tool-2026-03-01"],
    tools=[
        {
            "type": "advisor_20260301",
            "name": "advisor",
            "model": "claude-opus-5-6",
        }
    ],
    messages=[{"role": "user", "content": "Plan and write a log parser."}],
)
```

The `name` is not a label of your choosing. The other parameters, such as `max_uses`, `max_tokens` and `caching`, are optional.